Reviewing a pull request for an escape-room booking bot, a developer sees six stored logins whose addresses are all slightly off from the one the agent declares, `https://rooms.example.com/mcp`. She wants to know which to fix.

Claude Managed Agents (beta) matches a vault credential (a stored login for a Model Context Protocol, or MCP, server) by comparing its `mcp_server_url` with the server's declared `url` after normalizing both.

| Credential address | Difference | Match |
| --- | --- | --- |
| `https://Rooms.Example.com/mcp` | host casing | yes |
| `https://rooms.example.com:443/mcp` | default port | yes |
| `https://rooms.example.com/mcp/` | trailing slash | yes |
| `https://rooms.example.com/api` | path | no |
| `https://eu.rooms.example.com/mcp` | subdomain | no |
| `https://rooms.example.com:8443/mcp` | non-default port | no |

Only the last three need correcting. If no credential matches, the connection is attempted unauthenticated. On Amazon Bedrock, AgentCore Gateways replace server URLs.